If you'd like a script, and not a series of dialog boxes, to add your AWS KMS key on Claude Platform and attach it to a workspace, that route is available. It replaces the Claude Console steps for this part of setting up customer-managed encryption keys (CMEK). Check which workspace and key the script targets before running it, because attaching a key is irreversible. The interface to use is the Admin API.